**Is it 401 first, then 403, once a customer's link is gone?**

*I'm building a small state machine for Claude API linked billing and assumed that the errors progress in stages.*

They don't. A connection is the record that ties a customer's Claude organization to one of your user profiles. After it ends, every request sent with its access token can return either 401 `authentication_error` or 403 `user_profile_billing_not_authorized`, and the order isn't fixed. Your state machine has to accept either one on any request.

A 401 alone also doesn't establish that the connection ended, since an access token that expired or was replaced by a refresh produces it too. Try the newest token or a refresh first. Linked billing is a beta feature, and its behavior can change.